# How to build and test a Claude Code deep link with a prompt

A Claude Code deep link is a `claude-cli://` URL that launches Claude Code in a new terminal window, optionally with a working directory and a ready-made prompt. These steps assume that Claude Code has registered its link handler on your machine, which requires sending a prompt in an interactive session there first.

**1. Start from the base URL.** Every link begins with `claude-cli://open`. With no parameters, it starts Claude Code in your home directory and leaves the prompt empty:

```text
claude-cli://open
```

The optional query parameters are `q` for the prompt text, and `cwd` or `repo` for the working directory.

**2. Encode your prompt.** The value of `q` must be URL-encoded, for example by passing it through `encodeURIComponent` in a browser console. Spaces become `%20`, and each line break in a multi-line prompt is written as `%0A`. The limit is 5,000 characters.

```text
claude-cli://open?q=Summarize%20my%20notes.%0AList%20open%20tasks.
```

**3. Try it without publishing it.** Paste the URL into your browser's address bar, or open it from the shell. On macOS, the built-in `open` command does this:

```bash
open "claude-cli://open?q=Summarize%20my%20notes.%0AList%20open%20tasks."
```

**4. Check what appeared.** The input box should hold two decoded lines, `Summarize my notes.` and `List open tasks.` Below it, a warning line reads `Prompt from an external link`. That line remains on screen until you either send the prompt or clear it.

**5. Send when ready.** The link only populates the prompt, so press Enter once the text says what you want.